Before subagents can be folded into the main agent, their prompts have to be sorted. For the support-desk example in anthropics/single-agent-loop-kit, the 2026-10-09 audit went through the prompts looking for hard limits better enforced by a tool, persona text to remove, instructions that refer to other agents, and router rules that contradict one another. The findings, meant as input for the fold step, sit in the as-tool run's `PLAN.md` under the heading "Prompt notes".